**How do I remove my Link wallet from Claude Duet? I checked the connectors directory and there's nothing to turn off.**

Link, Stripe's digital wallet, is built into Claude Duet and isn't listed in the connectors directory, so you disconnect it inside Claude Duet:

1. In Claude Duet, select your Claude Duet avatar.
2. Select payments, then choose Link.
3. Select "Disconnect."

If you're disconnecting because of a purchase you don't recognize, also deny any pending approval requests and contact Link Support promptly. Link is available only in Claude Duet, a research preview for Pro and Max plans in the US, and it requires a US payment method.